After porting a subtitle-translation service from Python to Go, a developer stares at a home-made background loop that trades Google tokens for Claude API tokens and renews them. A TypeScript admin tool on the same Google Cloud project needs the same thing next.

The Anthropic SDKs already run the Workload Identity Federation (WIF) exchange and refresh loop. Each language has its own name for the option that turns it on:

- Python: `identity_token_provider`
- TypeScript: `identityTokenProvider`
- Go: `option.WithFederationTokenProvider()`
- PHP: `identityProvider`
- C#: `IdentityTokenProvider`
- Java: `IdentityTokenConfig`
- Rust: `.identity_token()`

The Go service uses `option.WithFederationTokenProvider()` and the TypeScript tool uses `identityTokenProvider`. Where the option takes a token provider, pass one that returns a fresh identity token from the Google metadata server. With a provider in place, the SDK calls it again and repeats the exchange before expiry, so the custom loop can go.